A chess-coaching site is adding move-by-move game commentary. The developer has the `claude-opus-5-6` card open in Azure's model catalog and a personal checklist that reads: region done, resource done, click the button.

One item is missing. Before deploying Claude Opus 5.6 in Microsoft Foundry, check that model's data retention requirement. The check belongs ahead of the deployment step, while it is still easy to select another model.

A second fact goes on the same line of the checklist. Foundry has two hosting options, Hosted on Azure and Hosted on Anthropic, and Claude Opus 5.6 is offered only as Hosted on Anthropic, an Anthropic-operated service running on Anthropic infrastructure. If the site later needs Azure hosting or a US Data Zone deployment, the developer has to choose a model hosted on Azure.